**`created_at`, `updated_at` and `last_used_at`**

`created_at` and `updated_at` are UTC timestamp strings on a Claude Tag Bundle credential, the secret that a Bundle holds for an outside service. A third time field, `last_used_at`, can be `null`. The example response of Update Bundle Credential, a beta Claude API endpoint, shows them this way:

```json
"created_at": "2026-12-09T18:00:00Z",
"last_used_at": null,
"updated_at": "2026-12-09T18:00:00Z"
```